A developer working with the Zoom Meeting SDK on Android should begin by confirming that joining a meeting works with the default UI, the alternative to a custom UI that the developer implements. That ordering is the recommendation of the Zoom plugin's Android Meeting SDK reference, `android.md`, which is part of the Claude plugin for Zoom integrations published in Anthropic's knowledge-work-plugins repository.